To take back a lasting sandbox path approval in Claude Code, open `/permissions` and delete the allow rule. Such a rule is saved when you pick **always** at the permission prompt, a choice that the prompt doesn't offer in every case. An ordinary approval holds for the current session. These prompts come from paths listed in `sandbox.filesystem.ask`, which needs Claude Code v2.1.354 or later.